Before a hotel chain builds its staff-training assistant, an architect sketches the design: upload each property's service manual once, store an identifier, and point Claude at that identifier in every conversation. The chain's two cloud teams propose Amazon Bedrock and Google Vertex AI as the places to run it.

The upload-once design is what Claude Platform's Files API provides. A file is stored, and Messages API requests refer to it through a `file_id` in a content block. That feature is unavailable on both proposed platforms: neither Amazon Bedrock nor Google Vertex AI offers the Files API. A design that depends on `client.files.upload` in the TypeScript SDK, or on a `source` of `{ type: "file", file_id }`, therefore can't be deployed on either one, and the architect has to settle the hosting question before the team writes upload code.